**Claiming the Claude Code cloud sessions credit**

The Claude Code cloud sessions credit is a one-time credit that Anthropic offered to existing Pro and Max subscribers when cloud sessions became generally available. It must be claimed by October 7, 2026, either at claude.ai/code/claim-credit or with this command in the CLI (command-line interface):

```
/claim-credit
```

The credits expire November 4, 2026, and Anthropic notes that terms apply.